**Q: I created the Claude Code GitHub App on our GHES instance. Does Claude now see every repo? I'd prefer to pilot with three or four first.**

You choose what Claude can access, in a separate installation step after the app is created. Open the GitHub App page on your GitHub Enterprise Server (GHES) instance and install the app on the repositories or organizations that you want Claude to work with. A small pilot fits this model well: you can begin with a subset, such as your three or four repositories, and add more later. This step is part of the admin setup for Claude Code's GHES support, which is available on Team and Enterprise plans.